Tomasz looks after developer laptops at a retail company. A few developers, tired of approving actions, have been looking for a way to switch Claude Code into its `bypassPermissions` mode, and he wants that option gone for everyone. Asking people not to use it leaves the choice with them. Claude Code managed settings, deployed by the platform team through mobile device management (MDM) or the admin console, can remove it, and an engineer's own settings files, project files and `--settings` values can't override a value set there.

The key goes inside the `permissions` object, and its value is the string `"disable"`:

```json
{
  "permissions": {
    "disableBypassPermissionsMode": "disable"
  }
}
```

Once this is delivered, nobody can enter `bypassPermissions` mode. Auto mode has its own separate key, `disableAutoMode`, which sits at the top level.